Tomás teaches a night course in software testing. A student shows him an AI review of her file importer: it reads well, but parts of the changed code were only read and never executed. Tomás wants a published example of an instruction that asks for execution.

He can show `prompts/again.md` from the `pr-review-crew` quickstart in Anthropic's anthropics/claude-quickstarts repository, in which a crew of Claude agents reviews pull requests. This prompt asks the agent to go over its review once more before finishing. For each changed function or branch, it says to "run what you have not run yet, with inputs meant to make the changed code raise."

To raise means to throw an exception. The instruction therefore sets both what to run, which is whatever remains unrun, and how to choose inputs, which should aim at failure. For the importer, Tomás suggests a malformed file as one such input.